**Grep and Glob rows in the Claude Code VS Code extension**

Grep and Glob rows, which display those two search tools' calls in the new look of Claude Code's VS Code extension, were improved in version 2.1.336 (December 3, 2026). Files that a search found were made to open as links under the row. The counts shown on these rows were changed to say what they count.